Several private Model Context Protocol (MCP) servers can sit behind one tunnel, so something must decide which server gets each request. That decision is made from the request's hostname. The same component ends inner TLS (the encryption layer that begins at Anthropic's back end) and checks upstream IP addresses against an allowed range. In MCP tunnels on Claude Platform, a research preview, this component is the proxy, Anthropic's routing half of the stack that runs alongside cloudflared.